Details about the system, kernel and hardware, plus the package managers and runtimes found on the PATH, reach Claude Code's built-in analytics plugin through `session.machine` on `$`. Other facts about the session come through `session.authorize`, `session.id`, `session.model`, `session.surfaces`, `session.cwd`, `session.repo` and `session.version`, while `session.identity` is consulted for its `kind` alone. The plugin making all of these calls is the `telemetry` mod.